**Cancelling a request when all traffic shares one channel**

Over STDIO, every Model Context Protocol (MCP) request travels on the same shared channel, which leaves a client with no individual stream to close when it wants to stop one request. HTTP clients close that request's SSE response stream, but STDIO clients have to name the request by its ID. SEP-2575 ("Make MCP Stateless", Final status, created 2025-06-18) makes this mandatory through the `notifications/cancelled` notification. Later protocol changes are not reflected in the SEP; the current specification is authoritative.